**Asking the user for confirmation from an MCP server**

Sometimes a Model Context Protocol (MCP) server wants a person's go-ahead for an action, or needs extra information from that person. The server asks by using `elicitation/create`. Under protocol version `2026-07-28`, the request is delivered through Multi Round-Trip Requests, MCP's pattern for servers to obtain input from clients. The feature is exposed by the client, not the server, and its name is elicitation.